`/v1/memory_stores/{memory_store_id}` is the path of one memory store (persistent, workspace-scoped memory) in Claude Managed Agents (beta). The HTTP method selects the operation:

| Method | Operation | Effect |
| --- | --- | --- |
| `GET` | GetMemoryStore | Returns the store's details |
| `POST` | UpdateMemoryStore | Updates the store |
| `DELETE` | DeleteMemoryStore | Deletes the store |

All three identify the store by the `memory_store_id` in the path.